An MCP tunnel in Claude Enterprise depends on three credentials that expire: the tunnel stack's connect token, its server certificate, and the certificate authority (CA). The tunnel stack is the software you install to run the tunnel. Once any one of these three passes its expiry date, requests sent through the tunnel fail. Set a separate reminder for each credential's date, keeping in mind that the credentials you track depend on the certificate option you chose.